**Q: How many seats do we get with CVP Red Team Access? Do service identities use them up?**

Under both Red Team Access and Specialized Access in Anthropic's Cyber Verification Program (CVP), the Granted Workspace, meaning the workspace your grant covers, is limited to 25 Approved Users. Those users must personally perform or directly supervise the work for which the grant was approved. Workload identities do not count toward the 25, so identities for your services leave the seat count untouched.

If 25 is too few, you may request additional Approved User seats in writing, and an email is sufficient. Defense Access works differently: it has no default limit on the number of Approved Users.